**Troubleshooting: a manually cached system prompt is not reused (Claude API, TypeScript SDK)**

*Symptom.* A request marks its system prompt for prompt caching, yet `response.usage.cache_read_input_tokens`, the count of tokens served from the cache, stays at zero on later calls.

*Cause 1: the prefix changed.* Claude API prompt caching is a prefix match, where the prefix is the leading content of the request. One different byte anywhere in it invalidates everything that follows. A `Date.now()` value or a UUID in the system prompt does this without any visible sign. Fix it by freezing the system prompt, listing tools in a deterministic order, and deciding deliberately where volatile content, meaning text that changes between calls, is placed.

*Cause 2: the entry expired.* The time-to-live (TTL) is how long a cache entry lasts. A marker written as `cache_control: { type: "ephemeral" }` gets the default of 5 minutes. If your calls are spaced further apart than that, request one hour by adding the `ttl` field:

```typescript
const response = await client.messages.create({
  model: "claude-opus-5-6",
  max_tokens: 16000,
  system: [
    {
      type: "text",
      text: "You are an expert on this large document...",
      cache_control: { type: "ephemeral", ttl: "1h" },
    },
  ],
  messages: [{ role: "user", content: "Summarize the key points" }],
});

console.log(response.usage.cache_read_input_tokens);
```

The two causes are independent. A longer TTL does not help when the prefix bytes differ from one call to the next, so compare the prefixes first and adjust `ttl` afterwards.